**Outcome, decider and headcount for a connector request**

A summary of Claude Enterprise connector decisions might show the result, who made the call, and how many waiting members it answered. The result (`pending`, `approved` or `denied`) and the decider appear on entries from the beta Connectors API at `/v1/organizations/connector_requests`, or at that path followed by `/{directory_connector_id}`; organizations with HIPAA readiness enabled don't have this API. The headcount lives elsewhere, in the Compliance API's Activity Feed, where the `admin_connector_request_resolved` activity holds it in `resolved_count`.